**Using BigQuery in a Claude Tag thread that was already open**

A user continuing an older Claude Tag thread who wants BigQuery results should tell Claude explicitly to use BigQuery, because an existing thread needs the service requested by name. Starting a fresh thread avoids that step, as the connection is picked up there automatically. Both behaviors apply to the Claude Tag BigQuery connector in channels where it is turned on.